**Debugging log: a refused request from a Python script that attaches EFS storage**

The script uses the Anthropic Python SDK and the Admin API to attach an Amazon S3 bucket to workspaces for customer-owned storage, the Enterprise Frontier Safeguards (EFS, beta) feature that keeps Sealed Safety Data in our own cloud account. One call failed, and these are my notes in order.

*Read the error first.* When the API refuses a request, the SDK call fails with an error whose text contains the entire response body. I searched that text for `error.details.error_code`. A teammate on the `ant` CLI would look for the same field, since the CLI prints the full body.

*Find out which credential went out.* My shell had both `ANTHROPIC_API_KEY` and `ANTHROPIC_AUTH_TOKEN` set. In that state the SDK sends the API key, while these requests need an access token with the `org:admin` scope. The fix was one line:

```bash
unset ANTHROPIC_API_KEY
```

*Check the account behind the token.* The scope isn't the only condition, because the account that the token belongs to must also have the admin role. Mine has it.

*Replace an old token.* After a break, a request came back with a 401 error. These tokens are short-lived, so I got a new one and assigned it to `ANTHROPIC_AUTH_TOKEN`.

*Review the beta header.* The SDK supplies the credential and `anthropic-version` on its own, and it adds `anthropic-beta: efs-2026-10-01` to External Storage requests (those about Anthropic's record of the bucket). The attach call is a workspace request that sets `inference_data_privacy`, where the SDK leaves the beta out. The script now passes `efs-2026-10-01` on its attach and detach calls.